**Q: `StreamResponse` cannot be resolved. I looked for it next to the Claude batch classes in the Java SDK. Where does it live?**

It sits in `com.anthropic.core.http`, apart from the batch types. The Message Batches API classes `BatchCreateParams`, `MessageBatch` and `MessageBatchIndividualResponse` all come from `com.anthropic.models.messages.batches`. A program that creates a batch and reads its results needs these imports:

```java
import com.anthropic.core.http.StreamResponse;
import com.anthropic.models.messages.batches.BatchCreateParams;
import com.anthropic.models.messages.batches.MessageBatch;
import com.anthropic.models.messages.batches.MessageBatchIndividualResponse;
```

Watch auto-import, because a second `BatchCreateParams` exists in `com.anthropic.models.beta.messages.batches` for batches sent through `client.beta().messages().batches()`. Code calling `client.messages().batches()` needs the non-beta class shown above.